**Pasted `platform.claude.com/data-controls/privacy` into my browser and ended up on some other Claude Console page. Dead link?**

The address still works. When it opens a different page, the **HIPAA compliance** card is on the page where you landed. That card is where an eligible organization accepts Anthropic's standard Business Associate Agreement (BAA) and enables HIPAA readiness, which is permanent.

If you don't see the card, check the top of the page for a dropdown menu and select **Organization** from it. The card appears for organization admins with the HIPAA management permission, so other users should ask an admin. The Console also hides the card if your company confirmed that the organization doesn't process protected health information (PHI).